Binder Gauntlet, a binder design guide in Anthropic's anthropics/life-sciences repository, advises saying in the declared use case where the compute runs, whether in the organisation's own cloud tenant or on premises, and that GPU steps are batch jobs there. The guide says this helps a reviewer understand why the traffic is long tool-driving sessions with job scripts going out and large result tables coming back. If a contract research organisation will express and assay the designs, the results paragraph may say so but should not name it.